**Q:** Should I parse stdout to learn which files Claude wrote during code execution? I'm on the Claude API with Go, and scraping printed filenames feels fragile.

**A:** No parsing is needed. The result block lists generated files in `b.Content.Content`, and each entry has a `FileID`. In the Anthropic Go SDK this holds for both `BashCodeExecutionToolResultBlock` and `CodeExecutionToolResultBlock`, so gather IDs from each:

```go
var fileIDs []string
for _, block := range response.Content {
    switch b := block.AsAny().(type) {
    case anthropic.BashCodeExecutionToolResultBlock:
        if b.Content.Type == "bash_code_execution_result" {
            for _, output := range b.Content.Content {
                fileIDs = append(fileIDs, output.FileID)
            }
        }
    case anthropic.CodeExecutionToolResultBlock:
        for _, output := range b.Content.Content {
            fileIDs = append(fileIDs, output.FileID)
        }
    }
}
```

On the bash block, check the type first, because any other value signals an error. Each collected ID can then go to `client.Files.Download`.